One agent can coordinate others in the Claude Managed Agents beta. Doing so brings session threads into play, along with tool confirmations that are cross-posted. The setup belongs on the agent, paired with a system-prompt line for runs. It names the `subagents`, enables `workflows`, and carries the type `multiagent_20261001`, all inside the `multiagent` field:

```
multiagent: {
  type: "multiagent_20261001",
  subagents: {...},
  workflows: {type: "enabled"}
}
```